A contractor building meeting minutes software for a homeowners' association has the bot in the Zoom call with recording switched on, yet no sound reaches her code. She is missing the step that asks for it to be delivered.

In the "Transcription Bot (Linux)" guide in the partner-built Zoom plugin for Claude, `StartRawRecording()` enables raw data access, and a separate subscription follows once it succeeds:

```cpp
auto* audio_helper = GetAudioRawdataHelper();
if (!audio_helper) {
    std::cerr << "[ERROR] Failed to get audio helper" << std::endl;
    return;
}

SDKError audio_err = audio_helper->subscribe(new TranscriptionAudioDelegate());
```

`GetAudioRawdataHelper()` returns the Meeting SDK's raw audio helper, and the code stops with an error if it is null. `subscribe` then registers a `TranscriptionAudioDelegate`, the guide's class derived from `IZoomSDKAudioRawDataDelegate`, which receives the audio and sends it to the transcription service. The code compares `audio_err` with `SDKERR_SUCCESS` and logs either the failure or "[BOT] Subscribed to audio successfully".